**Designing a receiver that is safe, fast, and repeat-proof**

Three problems can trip up a server that accepts events from Anthropic: an unverified request, a late reply, and a second copy of an event it already handled. Organization webhooks (Claude API, beta) call for one habit against each. Check the signature first, and believe the event only if it passes. Reply with any `2xx` status inside the 5-second window, and run anything slow once that reply is sent. Compare the event `id` with those already processed, and discard repeats.